**Having Claude script its own tool calls**

Jonas, a backend developer, heard from a colleague that Claude can write a script that calls its tools. He has never seen that happen in his own sessions in Code, the embedded Claude Code interface in Claude Desktop on third-party (3P), and he wonders whether something is broken.

Nothing is broken. The feature is Code Mode, an experimental Claude Code feature in which Claude writes scripts that call its tools. It's off until a user turns it on, and Jonas does that in his own Claude Code `settings.json` file.

His deployment has to permit it. Users can turn it on where Claude Desktop connects directly to Amazon Bedrock, Amazon Bedrock Mantle, Google Cloud's Agent Platform, or Microsoft Foundry and isn't managed from the Enterprise Admin Console. An administrator can also keep it off, for example by adding `REPL` to `disabledBuiltinTools`.